`{"type": "ephemeral"}` is the `cache_control` value placed on a long document's text block to cache it across a batch in Claude's Message Batches API. With the Python SDK, each `Request` repeats the same `system` blocks and changes only `custom_id` and the user message. Cache hits are best-effort.

```python
import anthropic
from anthropic.types.message_create_params import MessageCreateParamsNonStreaming
from anthropic.types.messages.batch_create_params import Request

client = anthropic.Anthropic()

system_blocks = [
    {"type": "text", "text": "You answer questions about an annual report.\n"},
    {
        "type": "text",
        "text": "<the entire contents of the report>",
        "cache_control": {"type": "ephemeral"},
    },
]

message_batch = client.messages.batches.create(
    requests=[
        Request(
            custom_id="summary",
            params=MessageCreateParamsNonStreaming(
                model="claude-opus-5-6",
                max_tokens=1024,
                system=system_blocks,
                messages=[{"role": "user", "content": "Summarize the report."}],
            ),
        ),
        Request(
            custom_id="findings",
            params=MessageCreateParamsNonStreaming(
                model="claude-opus-5-6",
                max_tokens=1024,
                system=system_blocks,
                messages=[{"role": "user", "content": "List the main findings."}],
            ),
        ),
    ]
)
```